**Q: Does the status line program inherit environment variables? I was planning to read an `ANTHROPIC_` variable and set `PYTHONPATH` for my imports.**

Neither variable will reach it. Claude Desktop on third-party (3P) gives the status line program the app's environment variables, with several groups removed:

- variables matching `ANTHROPIC_*`, `CLAUDE_*`, `ELECTRON_*`, or `GIT_*`
- variables that change which code a program loads, such as `PYTHONPATH` or `LD_LIBRARY_PATH`

The app's other variables pass through. Write the program so that it doesn't depend on the removed ones. For session details, read the JSON line that Claude Desktop sends on standard input, which carries the session ID, the model, and the session cost when they have values.